**Interactive connectors as full apps in Claude**

Interactive connectors in Claude can, starting November 10, 2026, open as full apps. They appear either beside the conversation or in full screen. This lets users work in tools like Adobe, Atlassian, Box, and Notion themselves, or ask Claude to make changes with them. Anthropic announced the change alongside Claude Whiteboards, Claude Sheets, and Claude Data.